Matching a security control across organizations or over time calls for a stable key, and labels like "Single sign-on (SSO)" are not one. In the Compliance API's Security posture results on Claude Platform, `display_name`, `current_value` and `desired_state` hold English text that may be reworded. The latter two can also be `null`: the current value for manual controls or when nothing was read, and the recommended value when none exists for the organization. The permanent identifier, shared by all organizations, is `id`, for example `sso_enabled`.